**Q: Wasn't it SEP-2575 that got rid of MCP sessions? I keep seeing two proposal numbers.**

The two Model Context Protocol proposals remove different things. SEP-2575 removes the `initialize` handshake and carries protocol version and capabilities per request, but it explicitly defers session removal to the other proposal. That other proposal is SEP-2567, "Sessionless MCP via Explicit State Handles" (created 2026-03-11), which removes sessions and the `Mcp-Session-Id` header.

So the handshake's removal belongs to SEP-2575, and the removal of sessions belongs to SEP-2567. The changes are complementary, and together they make MCP stateless at the protocol layer.